**Q: Claude Code Setup plugin: only MCP server suggestions, right?**

No, MCP servers are one of five categories. The Claude Code Setup plugin, which analyzes a codebase and recommends Claude Code automations suited to it, makes suggestions across all of these:

1. MCP servers
2. Skills
3. Hooks
4. Subagents
5. Slash commands

When it analyzes a project, the plugin surfaces the top 1-2 highest-value recommendations in each category. You can narrow it to MCP servers if that is all you care about, by asking "what MCP servers should I use?", and you then get an expanded list of 3-5 options.